# Routing drill: MCP escalations by urgency

The escalation matrix in SEP-2148 (MCP Contributor Ladder, created 2026-01-15, Final status) assigns each kind of issue in the Model Context Protocol project a first escalation, usually a second, and a timeline. Work out the route for each item before reading its answer.

**1. Someone violates the Code of Conduct in a community discussion.**
It goes to a Community Moderator first and a Core Maintainer second. The timeline is immediate.

**2. A contributor finds a security issue.**
This is also immediate, but it starts with a Core Maintainer. A Lead Maintainer, the role with ultimate authority over MCP, is the second escalation.

**3. A Member disagrees with a Maintainer's decision.**
A Core Maintainer hears it first, followed by a Lead Maintainer, on a timeline of 7 business days.

**4. A participant disagrees with a Working Group (WG) Lead or an Interest Group (IG) Facilitator.**
The route matches item 3: Core Maintainer, then Lead Maintainer, with the same 7 business days. For the detailed procedure on WG and IG disputes, SEP-2148 defers to SEP-2149 §1.5, which provides for designating a Core Maintainer without shared organizational affiliation to resolve the issue.

**5. Core Maintainers disagree among themselves.**
The Lead Maintainer takes it. This is the only row with no second escalation, and its timeline of 10 business days is the longest in the matrix.

The most likely mix-up is between items 1 and 2. They share the immediate timeline, yet conduct reports begin with a Community Moderator and security issues begin with a Core Maintainer.